**`CreateBitmapSourceFromHBitmap` in the Zoom plugin's WPF guidance**

`System.Windows.Interop.Imaging.CreateBitmapSourceFromHBitmap` is the call that the Zoom plugin's UI Integration Guide for the Zoom Video SDK on Windows recommends for the WPF sample. The plugin is partner-built and lives in the anthropics/knowledge-work-plugins repository. WPF rendering needs each `Bitmap` frame converted to a `BitmapSource`, and the guide presents this call as a faster alternative to encoding the frame as PNG through a `MemoryStream`.

```csharp
var source = System.Windows.Interop.Imaging.CreateBitmapSourceFromHBitmap(
    hBitmap,
    IntPtr.Zero,
    Int32Rect.Empty,
    BitmapSizeOptions.FromEmptyOptions());
```

Here `hBitmap` is the handle returned by `bitmap.GetHbitmap()`.